**Q: I keep seeing "Modern Web Guidance" in the Claude marketplace. What is it, and who's behind it?**

Modern Web Guidance is a plugin listed in the Claude marketplace, and its job is to keep a coding agent current with web best practices. It does this by embedding up-to-date web platform expertise directly into the agent's context, so the material is available to the agent while it works. The listing sums it up with the line "Keep your coding agent up to date with the latest web best practices". As for who stands behind it, the listing says the plugin is backed by the Google Chrome team.